# How to install and check a plugin with Claude Code 2.1.292

Claude Code 2.1.292 changed several steps in working with plugins. The checks below follow that release's behavior.

1. **Install in one step.** `claude plugin install` gained the option `--marketplace <source>`. It adds the marketplace if it is needed and then installs the plugin from it. The same policy checks apply as for `claude plugin marketplace add`, so the option does not bypass them.

2. **Check name lengths.** Agent names were limited to 256 characters, and a longer one is rejected. A `name` in a skill or a plugin file that runs past 256 characters is ignored.

3. **Rerun the tests.**

   ```bash
   claude plugin test
   ```

   Two situations that used to pass silently now fail the test: an `expect` that fails inside a hook the test registered, and a stub answer that the engine refuses.

4. **Review hook output.** If a hook writes `<system-reminder>` tags, they are escaped before Claude receives them.

5. **Watch local MCP connections.** Local (stdio) MCP servers were switched to negotiate protocol version 2026-07-28 by default on every install, Bedrock, Vertex and Foundry included. A server that ignores the newer protocol check costs one slow connect. After that it is remembered for 7 days and connected the older way without the wait. To opt out of the new negotiation, set:

   ```bash
   MCP_PROTOCOL_NEGOTIATION=legacy
   ```

6. **Pick an effort level for sub-agents.** The Agent tool received an `effort` parameter in this release, so Claude runs a sub-agent at the level the user asks for.